**Q: Could someone show a Python loop for recovering from rejected fallback credit retries?**

Fallback credit (Claude Platform beta) bills a refusal's retry on another model at cache read prices when you send its token. Build (messages, token) attempts, stop on success, step down on `anthropic.BadRequestError`, and re-raise on the last. This example falls back from `claude-opus-5-5` to `claude-opus-4-8`:

```python
client = anthropic.Anthropic()
messages = [{"role": "user", "content": "How do I prevent buffer overflows in C?"}]

def send(model, messages, token=None):
    return client.beta.messages.create(
        model=model,
        max_tokens=1024,
        cache_control={"type": "ephemeral"},
        messages=messages,
        fallback_credit_token=token or anthropic.omit,
        betas=["fallback-credit-2026-07-01"],
    )

def continuation(content):
    blocks = [block for block in content if block.type != "tool_use"]
    if blocks and blocks[-1].type == "text":
        blocks[-1] = blocks[-1].model_copy(update={"text": blocks[-1].text.rstrip()})
    return {"role": "assistant", "content": blocks}

response = send("claude-opus-5-5", messages)
details = response.stop_details
if details and details.type == "refusal":
    token = details.fallback_credit_token
    attempts = []
    if token:
        if details.fallback_has_prefill_claim is not False:
            attempts.append(([*messages, continuation(response.content)], token))
        attempts.append((messages, token))
    types = {block.type for block in response.content}
    if types.isdisjoint({"server_tool_use", "mcp_tool_use"}):
        attempts.append((messages, None))

    for index, (retry_messages, retry_token) in enumerate(attempts, start=1):
        try:
            response = send("claude-opus-4-8", retry_messages, retry_token)
            break
        except anthropic.BadRequestError:
            if index == len(attempts):
                raise
print(response.model)
```

The tokenless attempt is skipped after server tools have run.